A separate Claude Code agent handles progressive deployment for Anthropic's Continuous Integration team. Sachin Malhotra created it, and it runs with his own permissions. According to his August 18, 2026 article, most of the team's deployments happen behind a feature flag, and the agent can deploy progressively behind each of those flags. The first stage of a rollout usually has Claude managing canary traffic, monitoring for issues and automatically ramping a given feature flag up or down.